**Q: Is there a built-in way in MCP to have a tool argument's value also appear as an HTTP header?**

Yes, on the Streamable HTTP transport. In the Model Context Protocol (MCP) 2026-07-28 schema, a property schema inside a `Tool`'s `inputSchema` may carry an `x-mcp-header` annotation, which mirrors that argument's value into an HTTP header. The annotation goes on the schema of the individual property whose value you want mirrored. Which annotations are valid, and how the value is extracted, is governed by the rules in MCP's Streamable HTTP transport specification, so follow those rules when you add it.